**CMEK org, moving Opus 5.5 extraction jobs to Fable 5.2. Which request fields have to go?**

Two of them: `strict: true` and `output_config.format`. Both belong to structured outputs. In an organization with customer-managed encryption keys (CMEK), Claude Opus 5.5 supports structured outputs, and Claude Fable 5.2 does not.

Remove both settings from every request you move to `claude-fable-5-2`. Since those requests no longer use structured outputs, validate the model's output in your own code before passing it downstream. Requests that stay on `claude-opus-5-5` in the same CMEK organization can keep using structured outputs as they do now.